The repair script for an aquarium-care adviser does one small thing: it reads the position at the start of a Claude API error, deletes that single thinking block (earlier model reasoning kept in the history), and resends. The error is the 400 `invalid_request_error` that says "The block is bound to a different conversation."

The script is incomplete, because the position identifies only the first block that failed the prefix check. The full manual fix has these steps:

1. Strip the block that the error names.
2. Strip every `thinking` and `redacted_thinking` block after it in the same message.
3. Strip every `thinking` and `redacted_thinking` block in all later messages.
4. Retry the request.
5. Leave the stripped blocks out of later requests.

For the last step, the developer saves the cleaned history, so that the next turn doesn't reload the removed blocks from the app's database.